Every new hire on Tomás's team gets a note listing variables to export before starting Claude Code, and someone always forgets one.

The `env` setting replaces the note. It is an object mapping variable names to string values, and Claude Code applies it to every session and to the subprocesses it starts. Most of Claude Code's documented environment variables can go there. Any settings file accepts the key, so Tomás can roll a variable out through the project's `.claude/settings.json`:

```json
{
  "env": {
    "DISABLE_AUTO_COMPACT": "1"
  }
}
```

Project and local settings cannot set some variables, such as `CLAUDE_CONFIG_DIR` and `TMPDIR`, because a checked-out repository shouldn't control them. Those belong in the shell, user settings or managed settings. Claude Code drops them from project and local files and logs a warning visible with `claude --debug`.